Whether a React Native app must supply a passcode value when joining a Zoom meeting can depend on that meeting's settings, even though the API shape treats the value as optional. The partner-built Zoom plugin for Claude records this in its "Join Meeting Pattern" example with the note: "`password` is optional in API shape, but may be mandatory by meeting settings." The field in question is `password`, given to `joinMeeting` from `@zoom/meetingsdk-react-native`:

```tsx
import { useZoom } from '@zoom/meetingsdk-react-native';

const zoom = useZoom();

await zoom.joinMeeting({
  userName: 'participant-name',
  meetingNumber: '123456789',
  password: 'meeting-password',
  userType: 1,
});
```